**The nested field to drop when round-tripping a Claude Tag entry**

Trimming a fetched domain entry down to `match` and `action` is most of the work needed to resend that allow or block rule as an update, but one field remains nested inside `match`. It holds the optional Common Expression Language (CEL) condition, which the Claude Tag API can't set, so it has to be removed from the update. If the field holds an actual condition, the entry is read-only and can't be updated through this beta, Claude Enterprise-only API at all. The field is `match.condition` (`Match.Condition` in C# and Go, `request_match.condition` in Rust).